**Q: I'm new to Zoom CoBrowse, and my test page shows a couple of different PINs while I debug. How should the screen and the agent links be set up so nobody uses the wrong one?**

Show only one. The troubleshooting guide in the cobrowse-sdk skill of the Zoom plugin for Claude advises displaying exactly one primary PIN in the UI and labeling it clearly as "Support PIN". Provisional or debug PINs should not be surfaced to users. The authoritative value is the one from the SDK's `session.on("pincode_updated")` event. Links need care as well: when you open the agent page with `?pin=...` in the URL, the guide says to prefer freshly generated links and to avoid stale bookmarks.